A regulatory affairs specialist needs the protocol to state plainly when a person is out of the trial altogether, with nothing further asked of them. The clinical-trial-protocol skill that Anthropic publishes in the anthropics/healthcare repository covers this in protocol Section 7.2, Participant Discontinuation/Withdrawal from the Study, and lists five criteria.

First, the participant withdraws consent for all study procedures, so no further data are collected. Second, the participant is lost to follow-up, meaning they cannot be contacted despite documented attempts. Third, the investigator identifies a safety concern requiring immediate study discontinuation. Fourth, the sponsor terminates the entire study. Fifth, the participant dies, in which case the date and cause of death are still collected.

These criteria end participation entirely. They are separate from the skill's Section 7.1 list, under which a participant stops the intervention and remains in follow-up.